**Telling the user what an action did**

A one-click action in Anthropic's Email Agent Demo has two channels for surfacing information as it runs. One is a notification, which carries a priority of high, normal or low and a type of info, success, warning or error:

```typescript
context.notify("Action completed successfully", {
  type: "success",
  priority: "normal"
});
```

The other is a message injected into the chat session as user, assistant or system, through `context.addUserMessage`, `context.addAssistantMessage` or `context.addSystemMessage`. Both channels are methods of `ActionContext`, the object passed to the action's handler.